Tool calls are the only part of the Model Context Protocol (MCP) specification that the MCP connector currently supports. The connector is the beta Claude Platform feature that connects the Messages API to remote MCP servers without a separate client. Other features defined in the MCP specification are not available through it at present.